Server certificate renewal in a Claude Enterprise MCP tunnel install signs with the install's certificate authority (CA) but doesn't check when that CA expires. For the setup token and your own CA options, where this daily renewal runs, look up the CA's expiry date separately on the tunnel's page in claude.ai, since an expired CA makes tunnel requests fail.